**What else changes when a workspace turns on 30-day retention?**

*One service in our shared workspace needs a Claude model that requires data retention. The other services there call Claude Opus 5.5, which doesn't. If we flip the setting, those calls are unaffected, correct?*

They are affected. To use a model that requires data retention on the Claude API, you call it from a workspace with 30-day retention enabled, and that setting covers the workspace's requests to every model. It isn't limited to the model that demands it.

In your setup, the Claude Opus 5.5 requests sent from that workspace would come under the same 30-day retention setting, even though that model doesn't require retention. Check which traffic runs through a workspace before you enable the setting there.